The `surfaces` field in `disabledBuiltinTools`, which limits a removal to the Claude tab (`"claude"`) or Code sessions (`"code"`), works for three kinds of entry in Claude Desktop on third-party (3P) 19.9903.0 or later: `WebSearch`, `WebFetch`, and single-site entries such as `WebFetch(domain:example.com)`. An object naming any other tool removes that tool everywhere and produces a configuration warning. The same happens when `surfaces` contains neither accepted value. An object for `WebFetch` has no effect while Web Fetch is routed through the organization's own MCP server, so the tool stays on throughout the app.